**How Retry works in Resumable Messages**

Retry, in Claude Platform's Resumable Messages beta, means resending an earlier resuming request of the same turn when the turn is unfinished and the latest response left no usable resumption token. The request goes out with the token and the blocks that it had before, and every response that came after it is discarded. Two cautions apply. The option ends when that earlier token expires, and server tools can run a second time.